# Troubleshooting: Get a Model Fails on Claude Platform on AWS

**Symptom.** A curl call to the beta Get a Model endpoint (`GET /v1/models/{model_id}`) on Claude Platform on AWS returns an error instead of model information.

**Check the error code first.** The endpoint has two specific error codes, and both arrive with HTTP status 400:

- `claude_code_key_creator_not_member`
- `organization_on_hold`

The status alone cannot tell these two apart. Open the response body and read `error.details.error_code`, which is where the code appears. Like any method, this endpoint can also return the Claude API's general HTTP errors, so a failure will not always carry one of these two codes.

**Compare your command with the AWS form.** The request for Claude Platform on AWS looks like this:

```bash
curl https://aws-external-anthropic.$AWS_REGION.api.aws/v1/models/$MODEL_ID \
    -H 'anthropic-version: 2026-10-21' \
    --aws-sigv4 "aws:amz:$AWS_REGION:aws-external-anthropic" \
    --user "$AWS_ACCESS_KEY_ID:$AWS_SECRET_ACCESS_KEY" \
    -H "x-amz-security-token: $AWS_SESSION_TOKEN" \
    -H "anthropic-workspace-id: $ANTHROPIC_AWS_WORKSPACE_ID"
```

Confirm that `AWS_REGION` is set, since it appears in both the hostname and the `--aws-sigv4` string. Confirm that `--user` joins the access key ID and the secret access key with a colon, that the session token goes in `x-amz-security-token`, and that the workspace ID goes in `anthropic-workspace-id`.

**Check the value in the path.** `MODEL_ID` fills the `model_id` string parameter. The parameter accepts a model alias as well as a model identifier, so an alias is a valid kind of input here. Make sure the variable is set and spelled as you intend.